**I've been assuming ZDR is flatly impossible with Claude Managed Agents, no exceptions. Correct?**

Nearly, but one exception exists. The zero data retention (ZDR) status of Claude Managed Agents, which is in beta, is "not eligible," and the single carve-out is self-hosted Managed Agents under Legacy ZDR. Both parts of that condition matter: the deployment has to be self-hosted, and it has to fall under Legacy ZDR. Running self-hosted workers without Legacy ZDR leaves you at the default of not eligible. Keep in mind how the product stores data, too. Managed Agents sessions are stateful resources, and a session's transcript remains until you delete it.